A solo immigration lawyer keeps her client records in one browser tab and talks to Claude in another, and she is tired of copying details between them. She wants Claude to work with her firm's records directly.

If her firm keeps its work in Referent, the Referent plugin in the Claude marketplace addresses this. Its listing describes Referent as a "Legal AI Native CRM for law firms," where CRM means a system for managing client relationships. The plugin connects Claude to the firm's Referent workspace over MCP, the protocol that the connection uses, so Claude works with the firm's workspace itself.

To get it, she opens the listing at https://claude.com/marketplace/plugins/referent and selects "Add to Claude," which opens in a new tab.